**Worked example: one token request, two ways to authenticate**

A back end using Claude Platform OAuth has received an authorization `code` on its callback and now exchanges it at the token endpoint, `https://auth.claude.com/v1/oauth/token`.

With a client assertion, which is a JWT from the developer's identity provider, the JSON body looks like this:

```json
{
  "grant_type": "authorization_code",
  "code": "<code from the callback>",
  "redirect_uri": "<same URI as in the authorization request>",
  "code_verifier": "<PKCE code verifier>",
  "client_id": "<client ID>",
  "client_assertion_type": "urn:ietf:params:oauth:client-assertion-type:jwt-bearer",
  "client_assertion": "<JWT>"
}
```

The last three fields authenticate the app, and `client_id` is mandatory even though the assertion is present. They appear in every assertion-based `POST` to the token endpoint, to the pushed authorization request (PAR) endpoint at `https://auth.claude.com/v1/oauth/par`, and to the revocation endpoint at `https://auth.claude.com/v1/oauth/revoke`.

A confidential client that holds a client secret swaps the two assertion fields for one:

```json
{
  "grant_type": "authorization_code",
  "code": "<code from the callback>",
  "redirect_uri": "<same URI as in the authorization request>",
  "code_verifier": "<PKCE code verifier>",
  "client_id": "<client ID>",
  "client_secret": "<client secret>"
}
```

When storing these addresses in configuration, note that two others follow a different pattern. The approval page, `https://auth.claude.com/oauth/authorize`, has no `/v1` segment. User profile calls and customer-billed requests use another host altogether, the Claude API at `https://api.anthropic.com`.

Keeping the URLs configurable is practical because Claude Platform OAuth is a Beta Service. As prerelease software, its behavior, parameters and endpoints can change during the beta, and it might not suit production use.